A chess-coaching desktop app in Rust streams move explanations from Claude. If a request never gets going, it offers a retry button; if text stops partway, it marks the explanation incomplete. The Claude API Rust SDK makes this split with two types in the `anthropic` crate's root. A failed call returns `CallError`, matched as `Api` (an error response), `Timeout`, or `Connection`. A stream that fails after it starts returns `StreamError`:

```rust
match err {
    StreamError::Event(error) => { /* error event in the stream */ }
    StreamError::Timeout(error) => { /* client timeout in mid-stream */ }
    StreamError::Connection(error) => { /* connection failure in mid-stream */ }
    _ => {}
}
```

The first arm that matches wins, so narrower patterns, such as a guarded `CallError::Api(error)`, go above broader ones.